**Putting a plugin marketplace on Claude Desktop's Plugins page**

An administrator who keeps plugins in a Git repository, or who hosts a `marketplace.json` file, can have that collection appear as a marketplace on the Plugins page of Claude Desktop on 3P (third-party deployments). This works from version 1.17377.1. The administrator adds one object per marketplace to an array in the managed configuration. The setting's display name is "Plugin marketplaces", and the key that holds the array is `allowedPluginMarketplaces`.